**An issuer, a rule and a membership**

Say your tunnel software will present tokens from a Kubernetes cluster. The cluster must first be registered as an OIDC issuer; AWS IAM, Google Cloud and GitHub Actions are other providers that can fill this role. Next comes a federation rule whose scope is `workspace:manage_tunnels`. Last, the service account behind that rule has to be a member of the tunnel's workspace. All three are required to switch on **Set up programmatic access** when creating an MCP tunnel in the Claude Console, a research-preview feature of Claude Platform.